# Incident write-up: a note saved with half its text

*An illustrative case using the Claude API's TypeScript tool runner.*

**Setup.** A note-taking agent used `client.beta.messages.toolRunner` (beta) with `stream: true` and `claude-opus-5-6`. Its `save_note` tool, built with `betaZodTool`, accepted one string and had `eager_input_streaming: true`. The project was pinned to an `@anthropic-ai/sdk` release older than 0.121.0.

**What happened.** One turn reached `max_tokens` while the tool input was still being generated. The loop printed events and moved on without looking at `stop_reason`, and a partial note was saved.

**Contributing causes.**

1. The team relied on Zod validation. A truncated tool input can still satisfy its schema, so validation does not detect a cut-off.
2. SDK releases before 0.121.0 run a turn's tools even when that turn stopped with `max_tokens` plus a `tool_use`, with `refusal` or with `schema_enforcement_failed`.

**Fix.** After each turn the loop now inspects the final message. A turn holding a `tool_use` block goes on to execution only if it stopped with `tool_use` or `pause_turn`.

```typescript
class TruncatedToolInput extends Error {}

// inside: for await (const messageStream of runner)
const message = await messageStream.finalMessage();
const hasToolUse = message.content.some((b) => b.type === "tool_use");
if (message.stop_reason === "refusal") break;
if (hasToolUse && message.stop_reason === "end_turn") break;
if (hasToolUse && message.stop_reason !== "tool_use" && message.stop_reason !== "pause_turn") {
  throw new TruncatedToolInput(`tool input cut off by ${message.stop_reason}`);
}
if ((message.stop_reason as string) === "schema_enforcement_failed") {
  throw new TruncatedToolInput("output never matched the schema");
}
```

**Scope.** The `hasToolUse` flag separates the two meanings of `max_tokens`. With a tool call present, the error is raised and is not retried. On a text-only answer nothing is thrown: the loop finishes and the runner hands back the truncated text as its final message. Allowing `pause_turn` fits later releases too, since from 0.121.0 the runner resumes a paused turn on its own.